Async tools in Claude Managed Agents, a beta feature that lets the agent continue while its tool calls run, support one shared list of 14 models on the Claude API and on Claude Models on Google Cloud (Anthropic managed). The models are Claude Fable 5.2, Claude Mythos 5.2, Claude Fable 5.1, Claude Mythos 5.1, Claude Fable 5, Claude Mythos 5, Claude Opus 5.6, Claude Opus 5.5, Claude Opus 5, Claude Opus 4.8, Claude Sonnet 5.6, Claude Sonnet 5.5, Claude Sonnet 5, and Claude Haiku 5.5.